**Questions and answers on JAKALA's results with Claude**

*What is JAKALA, and what is its hybrid agent model?*
JAKALA is a Milan-headquartered data and AI company that is the subject of an Anthropic case study. In its hybrid agent model, agents built on the Claude Agent SDK analyze client account data and propose actions, and a human pod handles review, approval, and execution.

*Did clients rate the service more highly?*
JAKALA reported that they did. Client satisfaction scores rose 35 to 40 percent on the accounts running the hybrid model, as measured through structured client feedback cycles.

*How did client meetings change?*
The discussion moved from waiting for analysis to acting on it. Amedeo Guffanti, Global Managing Director of the Activation Business Line, said a conversation with a CMO is no longer "when will we have the analysis?" and has become "the analysis is here, what do we want to do?"

*Were junior employees the main Claude users?*
No. The heaviest users inside JAKALA proved to be directors and partners. Because the agents took on the assembly work, the value gathered around client strategy, advisory, and direction, the areas in which senior expertise counts most.

*What does the company plan next?*
Marco Di Dio Roccazzella, Global Managing Director of the Data and AI Business Line, framed the plan around the AI Factory, JAKALA's delivery model that joins proprietary data infrastructure, in-house AI products, and production agents. "The roadmap is not about adding more AI to JAKALA," he said. "It is about making the AI Factory the reference operating model for enterprise AI transformation in Europe."